Two teammates tune the same Claude-based contract-clause tagger on different machines. One can sort rounds by cost in a browser, while the other sees an HTML page with a single score and assumes something broke.

They have different report builders for Claude's eval hill-climbing loop. In the full viewer, the Summary tab at `report.html#tab=summary` is the per-round status table in sortable form, with the diff drawer showing a round's change one click away. A round's chat headline can simply point there. The lite report shows only the primary metric. With it, the markdown status table is what carries the guardrail, perf, `$/run` and `spend` columns, so that table is pasted under the headline in chat. The second teammate finds latency and cost there, or at the top of `narrative.md`, where the table is written after every round.